A missing decryption entry does not prove that no one at Anthropic read a message. When content is encrypted under a customer-managed encryption key (CMEK), the key may already be cached at the moment a reviewer opens it, because keys are cached briefly during operation. In that case the cloud KMS (key management service) audit log may show no separate line for the read. To account for individual human accesses, rely on the Access Transparency feed instead.